Building with Claude begins with a choice about who runs the agent loop. A developer can write the requests and the loop directly, or can have the loop and tools run on their behalf. These options are the two ways to build with Claude: the first is the Messages API, and the second is Claude Managed Agents, currently in beta.